**Q: If I say "update the memo" in the employment-legal plugin, I believe my earlier drafting is supposed to survive and the edits get labeled. True?**

True. The internal-investigation skill in Anthropic's employment-legal plugin instructs Claude to preserve prior drafting when it revises an existing investigation memo. After reporting what has changed in the log, Claude is told to ask: "Want me to update the full memo, or just the affected sections?" It then applies the updates and marks each changed section with this tag, which stays in place until the attorney reviews it:

```
[UPDATED: date]
```